An owner who connects QuickBooks and is immediately asked interview questions misses the "aha" moment and walks away unsure what the connection enabled. That is the reasoning given in the gotchas file of smb-onboard, the onboarding skill in Anthropic's Small Business plugin. Its remedy is a real run on the connected tool before any questions, which it credits with convincing the owner that finishing setup is worthwhile and with making onboarding more than filling in a form. The file calls this the prove-value step.